**What is Rogo, exactly? I saw it listed among Anthropic's customers.**

Rogo is an AI platform built specifically for finance. Anthropic's customer Q&A with the company, titled "How Rogo evaluates frontier models for institutional finance," lists it as a software startup located in North America, and names the Claude Platform as the Anthropic product it uses. Its users are financial professionals at major banks, investment firms, and advisory practices. In the Q&A, Strib Walker, Rogo's Head of Product, summed up the business in plain terms: Rogo helps "institutions operationalize AI inside their firms."